An IT administrator, Chen, inherited an event receiver labeled "test2" that points at a retired server, with no hint of who owns it. He wants a correct address, a readable label and a note for whoever comes next.

Three body fields of the Claude API's Update Organization Webhook Endpoint operation cover this. `url` is the HTTPS URL that deliveries go to and must be at least 1 character long. `name` is a short label. `description` holds notes about the endpoint. He sends them together to `POST /v1/organizations/webhooks/{webhook_endpoint_id}` with the beta header `anthropic-beta: webhooks-2026-10-07`:

```json
{
  "url": "https://hooks.example.com/anthropic",
  "name": "Ops alerts",
  "description": "Owned by the infrastructure team"
}
```

The event list and state stay untouched because he did not send them.